**Desktop developer here. My understanding is that an app built from a Claude artifact needs no code signing, no packaging step and no API key. Accurate?**

That's accurate. With Claude's "Install as app" feature, you describe your app to Claude, try it as an artifact, and then click "Install as app." You don't have to package or sign the result. The app uses your Claude account, so it needs neither an API key nor a separate login. Anthropic announced the feature on November 24, 2026, as a beta rolling out in Claude for Mac and Windows.